Levels is a service that connects three kinds of personal health data: readings from a continuous glucose monitor, food logs and lab results. According to the Levels listing in the Claude marketplace, it links them so that a user can see how their choices affect their metabolic health. The same listing offers a Levels connector, which makes this data available inside Claude.